A nonprofit's program coordinator keeps her team's documents in Zoom sorted by project. She wants a new list of action items to have a clear title and to land in the right project folder.

The tool for this is `create_file_with_content`, a Zoom Docs MCP tool described in the partner-built Zoom plugin in Anthropic's knowledge-work-plugins repository. It takes `file_name` for the document's name and `content` for its body. The plugin's example passes Markdown text as the content, with a heading and a bullet:

```text
create_file_with_content
  file_name: "Q1 Planning — Action Items"
  content: "# Action Items\n\n- Owner: ..."
```

Placement is handled by a third parameter, `parent_id`, which puts the document under a specific folder or parent object. It is optional, and the example call above leaves it out. Because the coordinator cares about the folder, her call adds `parent_id`.